# Test plan for a DLP deployment of Inference hooks

Data loss prevention (DLP) is the most common way Claude Enterprise organizations deploy Inference hooks. The AI security server, an HTTPS service that receives each governed request before inference, forwards the transcript to a DLP scanner and denies prompts that carry regulated or classified material. The cases below use a harmless marker string that the scanner is set to flag.

**Case 1: marker typed in a message.** Expect a denial of the whole request. Verdicts are limited to allow and deny, so a version with the marker masked out is not a possible outcome.

**Case 2: marker in an attached document.** The prompt frame, which is the payload your server gets for a prompt check, can hold the attachment's metadata and extracted text. The transcript might contain only the parts of the document that Claude reads as text, so try the marker in several places.

**Case 3: marker in a screenshot.** Expect no detection from the prompt check. Prompt frames carry no raw file or image bytes, and image-only content goes uninspected.

**Case 4: marker outside a message.** Put it in saved preferences, project instructions, project documents or selected code. This content might not be inspected, so a detection in one trial is no guarantee.

**Case 5: marker in a system prompt or tool definition.** Neither is ever sent to the server.

**Case 6: marker spoken in voice mode.** Voice prompts reach the endpoint. On a denial, the call usually ends with a general error and no deny reason. A small share of voice tool calls isn't sent, so voice needs a control besides Inference hooks.